Reading the entries on a Jotform form one by one is a different need from getting counts or averages across them. A user might ask Claude for the latest entries, or for those that arrived within a date range. When the goal is to see or read individual submissions like these, the Form Creator plugin's intended skill is list-submissions.